**No need to hardcode memory paths into a prompt**

A developer drafting prompts for a Claude Managed Agents agent starts typing out which directory holds its saved preferences and whether it is writable. That work is already done. Once a memory store (beta, persistent text documents) is mounted in the sandbox, the agent is told its mount path and access mode, together with its display name, its `description`, and whatever `instructions` were supplied. All of this arrives through a brief mount description that the platform inserts into the system prompt.